Python developers building custom tools for the Claude Agent SDK sometimes want arguments that Claude can omit along with a typed schema. The plain name-to-type dict given to `@tool` treats all of its keys as mandatory. One route to optional parameters is a JSON Schema dict that leaves them out of `required`. For a typed schema in which some keys are optional, use a TypedDict class.